An IT administrator, Oskar, gets a ticket from a developer: when her Claude Code conversation grows too large, the `/context` warning tells her to clear the session, while a friend's copy offers to summarize it. She wonders if her install is faulty.

The difference comes from `DISABLE_COMPACT`. When it is set, the warnings that `/context` prints at the top of its output name `/clear` instead of `/compact`. That applies to both forms: the `Context exceeds ... limit` warning, shown when the conversation is past the model's context window, and the compaction-window warning, shown past a boundary such as 200K on 1M-context models. Oskar checks whether `DISABLE_COMPACT` is set on her machine. If it is, the wording is expected, and `/clear`, which starts a fresh conversation, is the command to follow.